**Q: We're thinking of paying a few happy clients to recommend us. What has to be disclosed, and do we need contracts?**

The SEC compliance checklist in Anthropic's Claude for Financial Advisors plugin, dated to the rules as of July 2026, sets out checks for testimonials and endorsements. Disclosure must be clear and prominent and must cover three points: whether the promoter (the person giving the testimonial or endorsement) is a client or investor, whether cash or non-cash compensation is provided, and material conflicts of interest.

A written agreement is required with promoters compensated above the de minimis amount of $1,000 per 12 months. The promoter also must not be a "bad actor" under the disqualification provisions.